Fifty cents buys one million tokens read back from the prompt cache on Claude Opus 4.5, a tenth of the $5 that the same tokens cost as ordinary input. Storing them is the more expensive step, and its price depends on the duration chosen: $10 per million tokens for one hour, or $6.25 per million for five minutes. These are the prompt caching rates of this deprecated model only, and some other Claude models charge a smaller share of base input for reads.